**Interactive review interfaces for Automox in Claude**

Reviewing a patch approval, a policy's blast radius or a remediation to be applied can be done in an interactive interface when Claude is connected to Automox. Compliance triage and RBAC (role-based access control) access certification have such interfaces as well. These interactive MCP App UIs count among the 14 Model Context Protocol (MCP) resources exposed by the official Automox MCP server.